A museum's visitor-services coordinator has one graph of attendance by exhibit that sometimes shows upright bars and sometimes sideways ones. She wants assurance that the guide lines, axis numbers and hover values stay correct either way. In the bar chart pattern of the `/build-dashboard` skill, in the data plugin of Anthropic's knowledge-work-plugins repository, a flag named `isHorizontal` decides which axis carries the values: x when horizontal, y when vertical. Grid lines follow it, with `grid: { display: isHorizontal }` on x and `grid: { display: !isHorizontal }` on y. Tick formatting through the `formatValue` helper applies only to that value axis, and the category axis gets an empty `{}`. The Chart.js tooltip reads the bar's value from the matching axis:

```javascript
label: function(context) {
    return formatValue(context.parsed[isHorizontal ? 'x' : 'y'], options.format || 'number');
}
```